How can a project spread across many files end up in a panel that accepts just one? A technical writer documenting his team's tools runs into this puzzle with Claude's artifacts, the interactive content shown beside a claude.ai chat, where a frontend must be a single HTML file to render properly. Anthropic's web-artifacts-builder skill, described on November 12, 2025 in "Improving frontend design through Skills," handles it with scripts that do two jobs. The first job is helping Claude efficiently set up a basic React repo. The second comes after Claude is done editing: everything is bundled into a single file using Parcel, which meets the single-HTML-file requirement. Anthropic calls this one of the core benefits of skills. When scripts execute boilerplate actions, it says, Claude is able to minimize token usage while increasing reliability and performance.